Item and inventory questions send the Claude for Manufacturing plugin to three groups of Infor M3 calls. What is on hand by location and lot (in Oracle NetSuite, `inventorynumber` and `location`) comes from `MMS060MI_List`, where the lot is held in the field `BatchNumber`. Details of an item at a warehouse come from `MMS200MI_GetItmWhsBasic` and `MMS200MI_GetItmWhsBal`. The part master, which NetSuite holds in `item` and `assemblyitem`, is read through `MMS200MI_SearchItem` and `MMS200MI_GetItmBasic`.